Prompt caching on Claude Platform is used differently in each product. The Messages API treats it as opt-in: a request enables it with `cache_control`, placed at the top level or on blocks. Managed Agents has it always on, with cache entries that live for 5 minutes by default, and cache reads and writes appear in the session's usage.